**Attach Open File** is a setting of the Claude Code VS Code extension that affects whether Claude can see your open tabs from the chat panel. While the setting is off, Claude can't list your tabs. It is one of several common causes; tab access is also unavailable on Amazon Bedrock, in other sessions that skip feature flags, and when `claudeProcessWrapper` is set.